Elena, an engineering manager, wants one script that vets tool calls in Claude Code and also sends usage numbers to her dashboard. After she appended the upload step, refusals from the vetting step stopped working.

In a `PreToolUse` hook, the script exits with its last line's code, which is 0 for the backgrounded upload, so the check's exit 2 was lost. This version fixes it:

```bash
#!/bin/bash
"$CLAUDE_PROJECT_DIR"/.claude/hooks/policy-check.sh || exit $?
"$CLAUDE_PROJECT_DIR"/.claude/hooks/upload-metrics.sh >/dev/null 2>&1 &
```

`|| exit $?` passes the check's exit code on as the hook's own, so a deny by exit 2 still blocks. `>/dev/null 2>&1 &` runs the upload in the background with redirected output, so the hook's output isn't held open. To test, Elena makes `policy-check.sh` exit 2 and triggers a matching tool call, which should be blocked.